**I'm writing a typed wrapper around the Claude API. When I retrieve a Managed Agent by ID, what is the thing I get back called, and how do I recognize it in JSON?**

The return type of the beta Get Agent endpoint (`GET /v1/agents/{agent_id}`) is `BetaManagedAgentsAgent`, an object that represents a Managed Agents `agent`. In JSON it carries `"type": "agent"` at the top level. Here is a trimmed excerpt of the documented 200 response:

```json
{
  "id": "agent_011CZkYpogX7uDKUyvBTophP",
  "name": "My First Agent",
  "type": "agent",
  "version": 1
}
```

Read the top-level `type` for this check, since nested objects such as skills, tools and MCP servers have `type` fields of their own with different values.